**Q: Front-end dev here. Which blocks should my renderer draw between tool calls once we leave Claude Opus 5 for Claude Fable 5.2?**

Draw the non-empty `thinking` blocks that sit between `tool_use` blocks. Claude Opus 5 returns its between-call narration as `text` blocks. Claude Fable 5.2 returns it as progress-update `thinking` blocks, with at most one ahead of each tool call.

Your back end also has to set `thinking.display` on the Messages API request. The value `"updates"`, which is in beta, delivers the progress updates as text and keeps the reasoning hidden. The value `"summarized"` delivers both. Skip empty `thinking` blocks when rendering, but still pass every block back to the API unchanged, empty ones included.